A token total for a desktop automation session will exceed the cost of the tool definitions alone. Every captured screen or zoomed-in region sent back in a tool result counts as image input, and the execution results handed to Claude add more. An agent that also runs shell commands or edits files through the bash or text editor tools pays those tools' separate token costs. These items make up the additional token consumption of Claude's computer use tool.